# Event-Driven Video Rendering in the Zoom Video SDK for Web

The Zoom Video SDK for Web lets developers build custom video applications in the browser. It is event-driven, so the application listens for changes and then attaches or detaches participant video in response. The Video SDK Web reference in the partner-built Zoom plugin (repository `anthropics/knowledge-work-plugins`) says an app must register four listeners with `client.on(...)` to render participant videos properly: `peer-video-state-change`, `user-added`, `user-removed` and `user-updated`. In the code here, `client` comes from `ZoomVideo.createClient()` and `stream` from `client.getMediaStream()`, which works only after `join()`.

**Another participant's camera changes.** `peer-video-state-change` fires when a different participant's video state changes, and its payload holds `action` and `userId`. An action of `'Start'` means the participant turned video on, and `'Stop'` means they turned it off.

```javascript
client.on('peer-video-state-change', async (payload) => {
  const { action, userId } = payload;
  if (action === 'Start') {
    const element = await stream.attachVideo(userId, VideoQuality.Video_360P);
    container.appendChild(element);
  } else if (action === 'Stop') {
    await stream.detachVideo(userId);
  }
});
```

**Arrivals and departures.** When someone joins, `user-added` fires. Its handler should fetch the participant list with `client.getAllUser()` and render video for users whose `bVideoOn === true`. When someone leaves, `user-removed` fires, and the handler reads `userId` from the payload and cleans up that person's video element with `stream.detachVideo(userId)`.

**Other state changes.** Updates to a participant's state, such as muting or a video change, arrive through `user-updated`. The expected response is to call `client.getAllUser()` again and re-check each participant's state.